Desktop, Engineering, and Individual are the values Anthropic gave for surface, department, and account type, in that order, on one Claude changelog entry published November 30, 2026. That entry is the announcement of local tools in Claude Code cloud sessions, the research preview that lets a cloud session run commands on the user's own computer while the Claude desktop app is open and connected.